**`--max-turns`, `timeout` and other cost controls for Claude Code in GitLab**

`--max-turns` is a Claude Code CLI flag that limits back-and-forth iterations, and `timeout` is GitLab's job-level keyword that limits total execution time. Setting appropriate values for both helps control the cost of Claude Code GitLab CI/CD (beta). Specific `@claude` commands in comments also reduce unnecessary turns, and limiting concurrency controls how many runs happen in parallel.

```yaml
timeout: 30m
```